Customers running Claude on Amazon Bedrock or on Claude Models on Google Cloud (Google managed) rely on the platform's own transparency controls, since partners operate both services. Neither generates `anthropic_access` events, the Compliance API records of Anthropic personnel viewing content. Microsoft Foundry lacks these events too, as the feature behind them is unavailable there. That feature is Claude Platform's Access Transparency.